**Q: I came across something called Fibtec DocuGen in the Claude marketplace. What does it actually do?**

Fibtec DocuGen is a plugin that shows you information from DocuGen while you work in Claude Code. It covers two things. The first is your DocuGen credit, which you can check from Claude Code. The second is your documentation sessions: the plugin reports their status and their delivery facts. If you want to know how your credit stands or where one of your documentation sessions has got to, those are the questions it answers. The plugin is read-only, so it reports this information without acting on it, and its marketplace listing says that DocuGen is in pilot, with access by request.